`https://zoom.us/oauth/token` and `https://zoom.us/oauth/authorize` are two Zoom OAuth URLs with separate jobs, according to the API Selection Guide in the team-chat skill of the partner-built Zoom plugin (anthropics/knowledge-work-plugins). The first handles token exchange, and the second is kept for the user consent step. In the guide's Team Chat API sample, the consent redirect is built on the authorize URL before the returned code is exchanged for an access token:

```javascript
const authUrl = `https://zoom.us/oauth/authorize?response_type=code&client_id=${CLIENT_ID}&redirect_uri=${REDIRECT_URI}`;
```